To move Claude from your work or school Microsoft account to a personal one, or the reverse, remove the current connection and connect again. This switch applies on Free, Pro, Max, and Ultra plans, where Claude's Microsoft 365 connector supports both account types. Open claude.ai/customize/connectors/yours and choose **Microsoft 365**. The option that removes the connection is **Disconnect**, found either on that page or in the page's three-dot menu.